**Q: Quick way to check whether Claude Code's background service is alive, without digging through `~/.claude`?**

Run this in your shell:

```bash
claude daemon status
```

The command inspects background session state so that you don't have to read the files directly. It reports on the supervisor, which is the background service that keeps Claude Code background sessions working after you close agent view (a research preview feature) or your terminal. The output covers:

- whether the supervisor is reachable
- the supervisor's process ID and version
- the socket directory
- how many background sessions are live

It also prints a warning when the running supervisor's version differs from the version of the `claude` you invoked. For the state of individual sessions, use `claude agents --json`.